Femi moves between code repositories and plain folders of notes. He wants Claude Code to show his current branch when there is one, and nothing about branches when the folder isn't under git.

The multi-line example for the Claude Code status line, the bar that runs a configured script and displays its output, handles both cases. It gets the branch with `git branch --show-current` and omits the branch segment outside a git repository.

Bash tests for a repository first:

```bash
BRANCH=""
git rev-parse --git-dir > /dev/null 2>&1 && BRANCH=" | 🌿 $(git branch --show-current 2>/dev/null)"
```

Python wraps the call in try/except with stderr suppressed:

```python
import subprocess

try:
    branch = subprocess.check_output(['git', 'branch', '--show-current'], text=True, stderr=subprocess.DEVNULL).strip()
    branch = f" | 🌿 {branch}" if branch else ""
except:
    branch = ""
```

Node.js does the same with try/catch around `execSync`, passing `stdio: ['pipe', 'pipe', 'ignore']` to discard stderr.